**We run a developer tool built on Claude. If we adopt linked billing, we still have to keep some customer API key encrypted on our side, right?**

No. With linked billing on the Claude Platform, which Anthropic launched in beta in November 2026, no API key changes hands. A customer links its Claude Platform organization to your platform, and the usage is billed directly to that organization. Your platform therefore has no customer keys to store, encrypt or rotate. The customer benefits from the same design, because its API keys never leave its own organization. This replaces the usual arrangement, in which the customer shares a key and the platform is responsible for keeping it safe.